# Code review: a workflow launcher in the Python Agent SDK

The submitted code is meant to start a Claude Code dynamic workflow, a JavaScript script that Claude writes to coordinate many subagents.

```python
options = ClaudeAgentOptions(
    cwd=str(WORKSPACE),
    model=MODEL,
    allowed_tools=["Read", "Write", "Edit", "Glob", "Grep"],
)
prompt = "Fact-check /home/dev/work/investor_update.md and double-check everything."
```

**Comment 1: the allowlist omits `"Workflow"`.** SDK runs have no interactive permission prompts, so tool calls follow the rules configured here. The Claude Cookbook example published July 22, 2026 lists the Workflow tool explicitly and also sets `permission_mode="acceptEdits"` and `max_turns=40`.

**Comment 2: make the run self-contained.** Passing `setting_sources=[]` stops the run from loading user or project Claude Code settings.

**Comment 3: the prompt states a task but no structure.** For a workflow, the prompt should lay out the harness: which stages exist, one agent per item, what runs in parallel, which outputs are structured and what gets returned. Ask for a workflow by name and number the stages.

**Comment 4: drop the absolute path.** `cwd` already points at the folder. Tell Claude that, and require relative paths such as `sources/monthly_sales.csv` in both the script and the agent prompts.

Suggested revision:

```python
options = ClaudeAgentOptions(
    cwd=str(WORKSPACE),
    model=MODEL,
    allowed_tools=["Read", "Write", "Edit", "Glob", "Grep", "Workflow"],
    permission_mode="acceptEdits",
    max_turns=40,
    setting_sources=[],
)
prompt = """\
Use a workflow to fact-check the draft investor update at investor_update.md against
the source documents in sources/.
Structure the workflow exactly like this:
1. EXTRACT: one agent extracts the numbered claims as structured output.
2. VERIFY: one agent per claim, running in parallel.
3. SKEPTIC: one agent tries to refute each "confirmed" verdict.
4. REPORT: one final agent compiles a report. Return it as the workflow result.
The working directory is already set. Refer to every file by relative path in the
script and in agent prompts; do not embed absolute paths.
"""
```